**Cost audit: a long-running Claude Haiku 5.5 agent on the Messages API**

An agent's bill has climbed. Its settings and metrics at the time of the audit:

| Item | Value |
| --- | --- |
| Model | Claude Haiku 5.5 |
| Threshold compaction `trigger` | 150,000 (default) |
| Largest prompt growth per request | 10,000 tokens |
| Input read from prompt cache | 70% |
| Planned change | Message threads (beta) to cut cost |

**Finding 1: the compaction trigger is too high.** Threshold compaction shrinks the conversation once it reaches `trigger` tokens. For Claude Haiku 5.5 on the Messages API, a prompt over 100,000 tokens multiplies the price of all the request's tokens by 5, output too, and cache reads and writes count toward that size. The trigger should sit a little below 100,000 minus the largest growth. Anthropic's test with 10,000-token turns found 90,000 to be 70% cheaper per request than 150,000. Compacting between tasks before the limit is the other option.

**Finding 2: the cache share is low.** Anything below about 80% suggests that something is breaking the cache. Real agent loops read a median 84% over a full day, the top tenth read at least 94%, and a well-built loop deep in a task pays full price on less than 1% of its input.

**Finding 3: the value of caching depends on turn count.** Short Claude Managed Agents sessions on Claude Haiku 5.5 cost 1.7 times as much uncached. The multiple was 3.1 for Claude Sonnet 5.5 and 3.3 for Claude Opus 5.5 on SWE-bench Pro, and 7.3 for a Claude Sonnet 5.5 bug-triage agent. Shorter loops re-read less.

**Finding 4: threads won't lower the bill.** They end the resending while a thread lasts and improve time to first token, but the model reads the full conversation regardless. Every request should retain `cache_control`.